An operations engineer, Kofi, hears that Model Context Protocol (MCP) libraries are being officially ranked. His company's support tooling runs on one that has no rating, and he starts drafting an emergency migration ticket.

The rating scheme itself gives him no reason to rush. The SDK tiering system proposed in SEP-1730, created on 2025-10-29, was a new classification system that introduced no breaking changes. Its backward compatibility terms were that existing SDKs continue to function, that classification was opt-in initially, and that existing SDKs got a grace period to achieve tier status.

Under those initial terms, a missing tier could simply mean the maintainers had not applied. Kofi can keep his integration running and ask the maintainers whether they plan to self-assess and apply. Since SEP-1730 is Final and does not reflect later changes, he should check the current MCP specification and its changelog.